**Q: What is the anchor convergence chart in Clinical Trial Forecast, and what happens if the model has just one way of estimating the effect?**

As the skill's `sim_finalize.md` prompt (anthropics/life-sciences) specifies it, `anchor_convergence.png` shows the independent ways the model or evidence sheet arrives at the true effect. Examples are the phase-2-translation distribution, the class/reference-class readthrough, and a mechanism-based or alternative construction. Each appears as a horizontal point-and-interval bar on the effect scale, with the simulation's median marked and the convergence corridor shaded. When only one construction exists, the figure instead places four items on the same axis: the phase 2 point estimate, the shrunk estimate, the attenuated true-effect distribution and the design assumption.